`icon`, `documentationUrl`, `supportUrl`, `privacyPolicyUrl` and `termsOfServiceUrl` are optional string fields in a Claude Code plugin's manifest, `plugin.json`. All five feed the plugin's listing in Anthropic's directory. `icon` supplies the listing's icon, and the other four supply its documentation link, support link, privacy policy link and terms of service link, in that order.